**Q: Can I tone down the animation in `claude-security --tui`, or control its colors, icons and characters?**

The Claude Security plugin's full-screen view has one flag and several environment variables for this:

- `--nerd-fonts` shows icons, and your terminal must use a Nerd Font.
- `CLAUDE_SECURITY_REDUCED_MOTION=1` shows less motion.
- `NO_COLOR=1` shows no color.
- `FORCE_COLOR=1`, `2` or `3` uses 16 colors, 256 colors or full color, in that order.
- `LC_ALL=C` uses only ASCII characters.

For example, this Linux command gives less motion and ASCII-only output:

```
CLAUDE_SECURITY_REDUCED_MOTION=1 LC_ALL=C claude-security --tui --provider anthropic
```